**What exactly counts as one "memory" in Claude Managed Agents, and how big can it get?**

A memory is a single text document that lives inside a memory store, the workspace-scoped container that persists across sessions. Each memory can be at most 100KB.

Two things refer to a memory. It sits at a `path` within the store, which you choose when you create it, and it has an ID of the form `mem_...`. Creation works by `path`, while reading, updating and deleting one memory go through `/v1/memory_stores/{memory_store_id}/memories/{memory_id}`.

Since the 100KB limit applies to each document, longer text has to be split across several memories at different paths. The memory endpoints are in beta and use the header `anthropic-beta: agent-memory-2026-07-22`.